**Q: We just got Cowork on our Team plan. Isn't it the same risk as chatting with Claude? Why would I treat it differently?**

Cowork has risks of its own, so it deserves different handling. On Team and Enterprise plans, two traits create those risks. The first is its agentic nature: in Cowork, Claude carries out tasks and takes actions. The second is its internet access. Prompt injection attacks are one of the risks that come with this combination. Anthropic has put safety measures in place, yet the chance of such an attack remains above zero. For that reason, Cowork users are asked to be selective about the files and websites that Claude can reach, and to watch what it does.